A copywriter named Luis likes very short sentences and no semicolons, and he tells Claude so while working on his own drafts. The rest of the marketing team writes in a longer style, and he wonders whether his instruction will start changing what Claude produces for them.

If he says it in a direct message (DM) with Claude in Claude Tag, it won't. What Claude learns in a DM is kept to that DM. It is never added to the notes Claude shares across the workspace, and Claude's memory from Luis's DM is available only to Luis.

He can therefore state his style preferences in the DM and let them shape the work done there. If he later wants the team to benefit from one of them, he should say it in a public channel, where it helps everyone in that channel.